**How can I tell whether the project tags endpoints are even reachable for us? Nothing I send to the Claude Admin API gets past `404`.**

Use the request that lists your tag keys as a test, and keep the same Admin API key and headers as the failing calls. A `404` error on that request means that the project tags endpoints, which are in beta, aren't available to the request. Three causes are worth checking:

- **Missing beta header:** Send `ce-project-tags-2026-10-09` with every request.
- **Key from the wrong level:** The Admin API key is for a parent organization. Switch to a key from the organization that holds the projects.
- **No access:** Your organization doesn't have access to project tags.